`params.Tools` is where `EagerInputStreaming` gets set for a tool of the beta streaming tool runner in the Claude API Go SDK. The tool still goes into the `[]anthropic.BetaTool` slice given to `client.Beta.Messages.NewToolRunnerStreaming`, and it also appears in `params.Tools` as a `BetaToolParam`. That entry carries the `EagerInputStreaming` field along with the values of the tool's `Name()`, `Description()` and `InputSchema()`. Because the runner doesn't validate the input against the schema, the tool's handler has to check what it receives.